**Q: I need to retire a workspace in our organization from a script. Is that a DELETE call on the workspace?**

To archive a workspace, you send a POST request. The Claude API's beta organization API has an Archive Workspace endpoint for this, and its path is the workspace path with `/archive` added at the end:

```
POST /v1/organizations/workspaces/{workspace_id}/archive
```

Replace `{workspace_id}` with the ID of the workspace you want archived. When the request succeeds, the Claude API responds with HTTP 200 and a `BetaWorkspace` object describing the workspace. Because Archive Workspace is part of the beta organization API, treat it as a beta endpoint in your script.